A market research shop has survey-analysis sessions sitting idle with charts in their working folders. After a database restore, the engineer worries that those folders will vanish the moment sandboxes return.

They can. On self-hosted Claude Managed Agents, idle sessions can lose `/workspace` at the start unless the workspace retention setting is `0`. The setting is `CMA_SANDBOX_WORKSPACE_KEEP` in `.env`, or `dispatcher.retentionDays` in each sandbox values file on Kubernetes.

Before starting sandboxes, he notes his usual value, if he set one, so that he can put it back later. Then he sets it to `0` in the files of the release that he's starting, even if they lack the line:

```
CMA_SANDBOX_WORKSPACE_KEEP=0
```

A variable exported in a terminal overrides `.env`. In that case he notes the exported value instead and unsets it in the terminal where he started the servers.